Before a university's research computing unit got its own Claude Code policy, its members followed the same rules as everyone else. Priya, an Owner on the university's Enterprise plan, has been asked to give them those earlier rules back.

In Claude Code server-managed settings, those rules live in the organization-wide configuration, the single policy used before group-based mode. Priya opens it at `https://claude.ai/admin-settings/claude-code/managed-settings/org-wide`. If the current contents are newer than what she needs, she chooses an older version from that page's version menu. She then copies the settings and pastes them into the research group's configuration.

The trap is the **Restore this version** button on that page. Clicking it there changes the organization-wide configuration itself. Copying the settings into the group's configuration is the step that gives the group what it had.